A backend engineer at a publishing company already knows which traffic levels matter for his MCP server's `search` tool: 10, 25, 50 and 100 simultaneous calls. He has been looping over those numbers in a shell script, launching a separate test for each.

The MCP Inspector CLI replaces that loop with `--load-steps <list>`, which runs one stage per level in a `--load` run:

```bash
mcp-inspector --cli <server> --method tools/call --tool-name search \
  --tool-arg query=mcp --load --load-steps 10,25,50,100 --load-step-duration 30
```

This command runs concurrency 10, then 25, 50 and 100, for 30 seconds each. The levels mean calls in flight because `--load-step-by` defaults to `concurrency`, and in that mode `--load-concurrency` is refused. `--load-step-duration` sets the length of every stage, so `--load-duration` and `--load-requests` are refused too. The summary has one row per stage that ran.